**The Standard security profile**

Standard is the security profile recommended for most enterprise deployments of Claude Desktop on third-party (3P). A security profile is an example set of configuration keys for an administrator to adapt, not a built-in preset. Under Standard, telemetry and auto-updates remain on, which lets Anthropic diagnose issues and ship fixes. Users also keep the ability to extend Claude Desktop with connectors of their own.